Tomasz, a data analyst at a furniture retailer, inherited a Retool workspace from a colleague who left. He wants to see which resources it holds, learn their types, and run some code against one of them, ideally from Claude.

The Retool plugin for Claude lists four tools whose names refer to resources:

```
retool_list_resources
retool_get_resource
retool_get_resource_typescript_definitions
retool_execute_resource_typescript
```

Going by their names, the first lists resources and the second gets a single resource. The last two involve TypeScript: `retool_get_resource_typescript_definitions` gets TypeScript definitions for a resource, and `retool_execute_resource_typescript` executes TypeScript for one. Those four names line up with Tomasz's questions.

Resources also appear in the plugin's description on the Claude marketplace, which says users can "configure resources" directly from Claude Chat or Code once Claude is connected to their Retool workspace.